A support agent at a project-management startup gets tickets saying "my Zoom connection stopped working" and wants a checklist of causes. The partner-built Zoom plugin's token-lifecycle guide names four situations in which Zoom OAuth tokens stop working. When the user re-authorizes the app, all previous tokens for that user become invalid and new ones are issued. When the user removes the app, all their tokens become invalid, and they must re-authorize to grant access again. When the app itself calls `https://zoom.us/oauth/revoke`, the tokens become invalid immediately. Finally, the refresh token, which lets the app obtain new access tokens, can expire after a lifetime that varies; refreshing is then impossible and the user must re-authorize. The agent can ask customers whether they recently reconnected or removed the app.